**How can I tell who unlinked a customer, and when?**

*One of our Claude Platform OAuth customers suddenly shows `disconnected`, and support is asking me whether we dropped them or they left. Does the API say?*

Yes. For a `disconnected` user profile, the `GET /v1/user_profiles/{id}` response in the linked billing beta includes two useful fields. `last_revoked_at` gives the time that the last connection ended, and `last_revoked_reason.type` gives the reason. Two example reasons:

- `revoked_by_admin`: someone in the customer's organization who holds the Admin or Billing role unlinked your app.
- `revoked_by_app_owner`: your own organization or your back end unlinked the customer.

The first points to the customer and the second to you. Both are examples only, so write your code to cope with other reason values.